When every user session has its own agent pod, some component must create those pods as they are needed, send each `/sessions/{id}/messages` request to the correct one, and remove pods after their sessions have gone idle. In the Kubernetes tier of the Claude Agent SDK hosting cookbook (anthropics/claude-cookbooks), all three jobs fall to one service, built with FastAPI and managing pods through the Kubernetes API. That service is called the gateway.